Backend developer Arjun has taught Claude his team's release-note conventions in the Claude app, and he keeps retyping them in his terminal sessions. The conventions live in a skill, a package of specialized knowledge and workflows, and Claude Code can load it without retyping.

Skills enabled in Claude settings also load in Claude Code in the terminal when Arjun signs in with the same Claude account. That covers skills he created or turned on and skills an owner provisioned for his organization. Claude Code v2.1.273 or later is required. To check, he runs this command and looks under "claude.ai sync":

```
/skills
```

There are exceptions: skills don't sync when Claude Code is signed in with an API key, or when it runs on a cloud provider such as Amazon Bedrock.